Calls to a real model cost money, so a live run should not begin without the person's consent. For that reason Claude, when working in the anthropics/single-agent-loop-kit repository, is instructed to state how big a run will be and to get a yes before launching it. The instruction applies to anything in the kit that calls a real model, and it is written among the rules for changes in the CLAUDE.md of Anthropic's single agent loop kit.